**Our Claude setup is the Anthropic-managed one on Google Cloud. What address do I POST to when I want to register an end customer?**

On Google Cloud (Anthropic managed), the beta Create User Profile endpoint is reached through a URL that contains your Google Cloud project:

```
https://claude.googleapis.com/v1/projects/$ANTHROPIC_GOOGLE_CLOUD_PROJECT/locations/global/claudeOrganization/invoke/v1/user_profiles
```

The location segment is `global`, and the usual `/v1/user_profiles` path comes after `claudeOrganization/invoke`. The JSON body matches the one used on the direct Claude API (`name`, `metadata` and `external_user_details`), and so does the `anthropic-version: 2026-10-21` header. The bearer token is a Google access token, not an Anthropic API key.